An event-ticketing dashboard shows staff an Approve button and a Reject button whenever its operations agent stops to check before acting. The developer needs to wire those buttons to the session. In Claude Managed Agents (beta header `managed-agents-2026-04-01`), a paused tool call is an `agent.tool_use`, `agent.mcp_tool_use` or `agent.custom_tool_use` event with `"evaluated_permission": "ask"`. The answer is a `user.tool_confirmation` event, which carries the paused event's `id` as `tool_use_id` and a `result` of `allow` or `deny`. The Reject button sends this cURL request:

```bash
curl -X POST https://api.anthropic.com/v1/sessions/$SESSION_ID/events \
  -H "Content-Type: application/json" \
  -H "x-api-key: $ANTHROPIC_API_KEY" \
  -H "anthropic-version: 2026-10-21" \
  -H "anthropic-beta: managed-agents-2026-04-01" \
  -d '{"events": [{"type": "user.tool_confirmation", "tool_use_id": "sevt_abc123", "result": "deny"}]}'
```

The Approve button sends the same body with `"result": "allow"`. If the approved call is to a custom tool, the dashboard's backend still has to run that tool.